An online shop's developer holds two versions of the returns policy in Python variables and needs to drop both into a prompt for Claude without letting them blur together.

On Claude Platform, a Python f-string with XML tags handles this. XML tags are labels in angle brackets, and each part of the prompt gets its own pair:

```python
prompt = f"""<instructions>
Summarize the new text of our returns policy in two sentences
for the help center. The old text is there for background.
</instructions>

<old_policy>
{old_policy}
</old_policy>

<new_policy>
{new_policy}
</new_policy>"""
```

The prompt has three parts: the instructions, the old policy and the new policy. Before the prompt is sent, the app replaces `{old_policy}` and `{new_policy}` with the text of the two policies. The names in curly braces are placeholders that get filled in, while the names in angle brackets stay in the prompt as labels for Claude.